**Q: The legal checks in brand-review run even if no brand guidelines are set up, correct?**

Correct. The `brand-review` skill in Anthropic's Marketing plugin (repository anthropics/knowledge-work-plugins) puts these under the heading "Legal and Compliance Flags (Always Checked)" and tells Claude to flag them regardless of whether brand guidelines are configured. There are six: unsubstantiated claims, missing disclaimers, comparative claims, regulatory language, testimonial issues and copyright concerns. The rest of the review changes with the setup, using either four brand-specific dimensions or a generic check of clarity, consistency and professionalism, but these six flags apply in both cases.